On the help desk of an online language school, Kwame gets a ticket from a teacher whose embedded class page says the call can't be found. A colleague suspects that the long number stored by their backend differs from the one that teachers see on screen.

The page is returning Zoom Meeting SDK Web error 3001 or 3610, both meaning "Meeting does not exist". The Zoom plugin's error reference, in Anthropic's knowledge-work-plugins repository, lists three causes: a typo in the meeting number, a meeting that was deleted, and confusion between Meeting ID and Meeting Number.

It also settles the colleague's doubt with a note: the Meeting ID from the API and the Meeting Number shown in the client are the same. Kwame therefore compares the digits for a typo and then checks whether the meeting was deleted.